**Q: I'm curious how the first attempt went. When the Wiz engineer sat down to move pypdf to Go with Claude Code, how soon did he have anything working, and why that tool?**

Liron Levin tried the migration on a Saturday, according to Anthropic's Wiz customer story. Within one hour of prompting, basic functionality was working against hundreds of test PDFs. After roughly ten hours of iterative development, the new Go library handled all 500 of his pathological test cases.

When Levin evaluated tools for migrating the Python PDF library, the differentiator was Claude Code's contextual understanding. His assessment was: "Its problem-solving abilities are on another level compared to other tools."